**Where old messages get altered before replay**

A media URL is signed again, an attachment falls to a cap, a tool result is trimmed later, a regex deletes a reminder tag. Elsewhere the messages array is sliced, `thinking` blocks are filtered, or turns pass through the application's own message types. Under the Claude API's preserved thinking, used by Claude Mythos 5.2 and Sonnet 5.5+ among others, changed earlier messages invalidate the reasoning after them. `prefix_diff.py --scan` searches source code for all seven patterns, and its regex matches stay unproven until captured requests or the API show the edit.